An events directory wants one-line teasers for upcoming concerts, produced in bulk by `claude-opus-5-6`. Its developer grabbed the first item of each reply's content list and assumed it was the teaser, a shortcut that works only when that first item happens to be text.

In the Message Batches API, which runs Messages API requests asynchronously, a result whose type is `"succeeded"` holds Claude's message at `result.result.message`. The message's `content` is a list of blocks, each with a `type`. The Python SDK pattern searches for the first block of type `"text"`:

```python
for result in client.messages.batches.results(message_batch.id):
    if result.result.type == "succeeded":
        msg = result.result.message
        text = next((b.text for b in msg.content if b.type == "text"), "")
        print(result.custom_id, text)
```

The final `""` is the default that `next` returns when no text block exists, so the loop continues without raising an exception.